Getting from a fresh machine to a baseline eval run takes a short sequence in Anthropic's agent decomposition exercise. A participant clones anthropics/cwc-workshops, changes into `cwc-workshops/agent-decomposition` and runs `uv sync`. Next comes `cp .env.example .env`, with an `ANTHROPIC_API_KEY` added to the new file. Running `uv run seed` then creates 250 SKUs of simulated inventory data, after which `uv run evals --agent before` produces the baseline. These are the setup steps for the StockPilot workshop.